An education company's developer compares the Slack channels Claude knows about against a list kept in version control. New entries keep appearing that her code never created, though manual setup is locked.

Claude Tag read-only mode refuses setting a channel up in claude.ai's administrative settings, but three allowed actions can still set one up as a side effect:

* Using Claude in the channel for the first time
* Saving an allowed setting on the channel, such as reply mode (`reply_mode`)
* Adding Claude to the channel in Slack, unless Claude is off there

A channel set up this way appears in the list of channels from the Claude Tag API, a beta for Claude Enterprise organizations only. A tutor using Claude for the first time in a new course channel is enough, so her comparison should expect channels it didn't create.